**Failed PAC script downloads for the sandboxed shell**

The PAC (proxy auto-configuration) script download for the sandboxed shell in Claude Desktop on 3P on macOS and Windows can fail when the sandbox starts, for example right after a VPN change. A response that isn't a PAC script, such as a sign-in page, counts as a failure. For the address in the OS proxy settings, the app retries for about a minute and then again when new commands start in the sandbox. After a retry succeeds, commands that start afterward use the script without an app restart. A failure leaves in place a script the shell already has from the same address.